**Q:** We deny `Create*`, `Update*` and `Delete*` under `aws-external-anthropic`. That freezes which workspaces a telemetry destination covers on Claude Platform on AWS, doesn't it?

**A:** No, that deny still allows adding and removing workspaces, because those IAM actions use other verbs:

```text
GET    /v1/organizations/telemetry_destinations/{id}/workspaces
       ListAccountTelemetryDestinationWorkspaces
POST   /v1/organizations/telemetry_destinations/{id}/workspaces/{workspace_id}
       AddTelemetryDestinationWorkspace
DELETE /v1/organizations/telemetry_destinations/{id}/workspaces/{workspace_id}
       RemoveTelemetryDestinationWorkspace
```

Deny the add and remove actions by name. They apply to the workspace in the route, and only on a destination whose **Workspaces** option is **Selected**. An **All except** list is changed through `UpdateAccountTelemetryDestination` instead. The list action is account-scoped and needs `Resource: "*"`. CloudTrail classifies all three routes as Management events, meaning control-plane operations.